`runner.append_messages(...)` in the Python Claude SDK tool runner (beta) does not stop a requested tool function from running, so it can't act as an approval gate. Leaving the loop with `break` does stop the function, but the call stays pending, so call `runner.close()` before leaving. Gating works differently in each SDK's runner. For tools whose destructive operations need human approval, prefer the manual agentic loop and check approval inline before calling the function.

```python
# inside the runner loop, when approval is refused
runner.close()
break
```